**Closed matters are archived, not deleted**

A practitioner who expects closed files to be removed under a retention policy will not get that from closing a matter in Anthropic's employment-legal plugin. The operative wording is "Closing archives a matter; it does not delete. Retention policy is out of scope." Enforcing retention is therefore among the tasks expressly disclaimed by the matter-workspace skill, which manages per-client folders for the plugin in the claude-for-legal repository.